**How Claude Managed Agents names the events a session emits**

A Claude Managed Agents session reports its activity as typed events, which a client reads by streaming `GET /v1/sessions/{id}/events/stream` or by polling `GET /v1/sessions/{id}/events`. Received event types use dot notation, and the part before the dot is a namespace. There are four namespaces:

- `agent.*` covers what the agent says and which tools it touches.
- `session.*` covers session and thread state, updates, usage and errors.
- `span.*` covers model requests and outcome evaluation.
- `workflow_run.*` covers workflow runs.

Within `agent.*`, two events are easy to confuse. `agent.message` holds the agent's text output, so it is the event to render for a reader. `agent.thinking` sounds similar but holds no reasoning text. It only signals that the agent is thinking, which makes it suitable for a progress indicator. A third member of the family, `agent.thread_context_compacted`, announces that the conversation context was compacted.

The `span.*` namespace brackets units of work. `span.model_request_start` marks the moment model inference started, and `span.model_request_end` marks its completion. Outcome-oriented sessions, meaning those where the client sent `user.define_outcome` to begin a rubric-graded iterate loop, add three more span events. `span.outcome_evaluation_start`, `span.outcome_evaluation_ongoing` and `span.outcome_evaluation_end` track the grader's progress.

Because the prefix identifies the family, a dispatcher can split each `type` string at the dot and route on the first part. Transcript rendering takes `agent.*`, lifecycle logic takes `session.*`, timing and grading displays take `span.*`, and a run tracker takes `workflow_run.*`.